A vendor negotiation brief written in Claude Cowork draws on three kinds of input, each with its own connector. To open with actual spend rather than list price, connect Brex. To bring in the signed contract, the renewal PDF, and comparable quotes kept in the procurement folder, connect Google Drive. To reflect what stakeholders are asking for and where they feel pain, Cowork can read the vendor channel through Slack, the only one of the three marked optional.